**Autonomous versus interactive coding agents on Claude Sonnet 5**

An autonomous, asynchronous coding agent receives a single user turn and proceeds from there. An interactive, synchronous coding agent involves multiple user turns. On Claude Sonnet 5, these two kinds of agent can differ in both token usage and behavior. A developer who has observed the model in one arrangement should allow for the possibility that it consumes tokens or acts differently in the other.